An industry analyst preparing a slide on voice AI adoption needs two top-line numbers: how much talking has happened on one company's platform, and which language model people pick there. Anthropic's case study on Hume AI lists both among its headline metrics. It reported over 2 million minutes of AI voice conversations completed. It also reported that 36% of users choose Claude, a share higher than that of any external LLM (large language model) integrated with Hume's speech-language foundation model. The analyst should cite these as the case study's headline figures, since the body of the same case study gives the conversation total as "nearly 2 million minutes" for Hume's EVI voice platform.